# Troubleshooting: unsupported content in tools and MCP conversions (Anthropic TypeScript SDK)

These entries cover the SDK's beta tool helpers and its Model Context Protocol (MCP) helpers from `@anthropic-ai/sdk/helpers/beta/mcp`. In the code, `anthropic` is an `Anthropic` client and `mcpClient` is a connected MCP client.

## `UnsupportedMCPValueError` is thrown while building a request

**Cause.** `mcpMessages()` or `mcpResourceToContent()` met a value that the Claude API doesn't support. A resource link is one example, and an unsupported MIME type is another.

**What to do.** A resource read with `mcpClient.readResource({ uri })` has two routes. `mcpResourceToContent(resource)` places it in a message's `content` array and is subject to this check. `mcpResourceToFile()` prepares it for upload and has no MIME type restriction:

```typescript
const fileResource = await mcpClient.readResource({ uri: "file:///path/to/data.json" });
await anthropic.files.upload({ file: mcpResourceToFile(fileResource) });
```

## An MCP tool returned unsupported content, but no exception appeared

**Cause.** This is the defined behavior. For tools produced by `mcpTools()`, `anthropic.beta.messages.toolRunner()` answers an unsupported return value by giving Claude a tool result with `is_error: true`, in place of throwing `UnsupportedMCPValueError`.

**What to do.** Don't rely on catching that error class to detect this case. Check what the MCP tool returns, looking for resource links or unsupported MIME types.

## A tool needs to show the model a picture of what went wrong

**Cause.** Throwing from a tool's `run` function is a route for text, and the Claude API rejects error results with non-text content.

**What to do.** Skip the throw and make the image the return value of `run`. Here `result.screenshot` is base64 PNG data from your own code:

```typescript
return [
  {
    type: "image",
    source: { type: "base64", data: result.screenshot, media_type: "image/png" }
  }
];
```